**Hi all! I inherited a Claude API helpdesk app and want to find the stuff we send over and over. Where does that usually hide in the code?**

Two places are worth a look in the request-building code. Start with reference material: see whether documentation or a product manual is inlined into every request. Then turn to tools, and answer two questions: how many tokens the tool schemas (the definitions that describe your tools to Claude) take up, and whether every request really needs every tool.

For a helpdesk app, you might find the full user guide pasted into each call, or a password-reset request that carries schemas for billing and shipping tools it never uses. Write down what you find as part of the cost profile, so you can size these items before changing anything.